# How to write a cached git status line for Claude Code in Bash

Claude Code's status line displays the output of a script that receives session JSON on stdin. These steps build a Bash script that stores git results in a temp file.

**1. Read the input and build a per-session cache path.** `jq` extracts the model name, the working directory and the session ID:

```bash
#!/bin/bash
input=$(cat)
MODEL=$(echo "$input" | jq -r '.model.display_name')
DIR=$(echo "$input" | jq -r '.workspace.current_dir')
SESSION_ID=$(echo "$input" | jq -r '.session_id')

CACHE_FILE="/tmp/statusline-git-cache-$SESSION_ID"
CACHE_MAX_AGE=5  # seconds
```

**2. Define staleness.** The cache is stale when the file doesn't exist, or when the current time minus its modification time exceeds `$CACHE_MAX_AGE`:

```bash
cache_is_stale() {
    [ ! -f "$CACHE_FILE" ] || \
    [ $(($(date +%s) - $(stat -c %Y "$CACHE_FILE" 2>/dev/null || stat -f %m "$CACHE_FILE" 2>/dev/null || echo 0))) -gt $CACHE_MAX_AGE ]
}
```

Keep `stat -c %Y` (Linux) ahead of `stat -f %m` (macOS). Run on Linux, the macOS form sends a filesystem report to stdout before it fails, and the captured text would break the subtraction.

**3. Refresh when stale.** Save one line in the form `branch|staged|modified`, or `||` outside a repository:

```bash
if cache_is_stale; then
    if git rev-parse --git-dir > /dev/null 2>&1; then
        BRANCH=$(git branch --show-current 2>/dev/null)
        STAGED=$(git diff --cached --numstat 2>/dev/null | wc -l | tr -d ' ')
        MODIFIED=$(git diff --numstat 2>/dev/null | wc -l | tr -d ' ')
        echo "$BRANCH|$STAGED|$MODIFIED" > "$CACHE_FILE"
    else
        echo "||" > "$CACHE_FILE"
    fi
fi
```

**4. Read the line back and print.** Setting `IFS` to the pipe splits the fields, and `${DIR##*/}` keeps the directory's base name. The git part appears only when a branch was cached:

```bash
IFS='|' read -r BRANCH STAGED MODIFIED < "$CACHE_FILE"

if [ -n "$BRANCH" ]; then
    echo "[$MODEL] 📁 ${DIR##*/} | 🌿 $BRANCH +$STAGED ~$MODIFIED"
else
    echo "[$MODEL] 📁 ${DIR##*/}"
fi
```